**I call the Claude API with my own HTTP client, no SDK. Is there anything at the socket level that helps with idle connection timeouts?**

Yes: turn on TCP socket keep-alive. Some networks drop a connection that has sat idle, which can make a long request fail or time out before a response arrives. In a direct integration, setting keep-alive on the socket can lessen the impact of those timeouts.

Treat it as a partial mitigation, since it helps on some networks and isn't a guarantee. For long-running requests, particularly those beyond 10 minutes, still consider the streaming Messages API or the Message Batches API.

If you later switch to the Anthropic SDK, note that it already sets a socket option for TCP keep-alive on its own.